**Which events a streaming client has to handle**

A client that reads a streamed reply from `POST /v1/messages` on the beta Claude Messages API meets six kinds of event. Three concern the message as a whole: `message_start`, `message_delta` and `message_stop`. Another three concern a single content block and carry a number called `index`; their names are `content_block_start`, `content_block_delta` and `content_block_stop`. Together the six form the `BetaRawMessageStreamEvent` union.